A presenter with an existing deck may need one more slide, a tighter section, or a chart where there is now a wall of text. All three jobs can be done inside PowerPoint by describing them in a chat interface: adding slides, editing single sections and elements, and turning dense text into native PowerPoint visuals and charts. The product that offers this built-in chat is Claude for PowerPoint.